**Q: I grouped Claude cost by a tag, and my parser fails: the key came back in different case, and one value reads `anthropic:unknown:` plus an ID. What's going on?**

Both are expected from the beta Get Cost By Dimension endpoint (`GET /v1/organizations/analytics/cost`). `group.tags` holds the row's value for each tag in `group_by[]`, nested under its namespace:

```json
{"claude_project": {"cost_code": "CC4410"}}
```

Keys match ignoring case, so look them up case-insensitively. A value is null when the usage has none for that key, and `tags` itself is null unless a tag is in `group_by[]`.

Under the `claude_apps` namespace, a value that isn't one of the key's values appears as `anthropic:unknown:<id>`, where `<id>` is the value's ID, or as `anthropic:unknown` if it has no ID. You can filter on these labels.